**Claude Code behind LiteLLM returns 401 `Invalid proxy server token passed`. Cause?**

There are two possible causes for a `401` from an LLM gateway that names an invalid or unrecognized token, and LiteLLM's message is one example of such an error. Either the gateway didn't issue the credential that Claude Code is sending, or the credential travels in a header that the gateway doesn't read.

Start with the header. Check which environment variable your kind of credential needs, because a valid key in the wrong variable can end up where the gateway never looks. If the key turns out to have been revoked, regenerate it at the gateway and give Claude Code the new one.